**Dropping a failed `Client` from a mod's drawing**

To remove a broken `Client` from a pane or other render site, a Claude Code mod needs its `ui.render` hook, which returns what to draw, to run again and leave the `Client` out. Claude Code supplies that additional run without a redraw request, on the condition that the mod handles the `ui.fault` event. The order is fixed: the `Client` fails, the mod's `ui.fault` hooks run and return, and then `ui.render` is called one more time.